**Q: Multiple Claude accounts, same email address. Asking for deletion. Do I just give the email?**

The email address alone isn't enough. When several Claude accounts are associated with one email address, you need to specify which of those accounts you want deleted when you make the request. Name just one if that is all you want removed, or list each account that should go.

This applies to Anthropic's consumer products: Claude Free, Pro and Max, and Claude Code used from accounts on those plans. Choose carefully, because deleting an account is permanent and ends your access to its saved chats. Any account with a Pro or Max subscription needs that subscription cancelled and lapsed before deletion.